The Rate Limits API lets code read an organization's rate limits on Claude Models on Google Cloud (Anthropic managed). For a visual check, the Claude Console has a Rate limits page at `platform.claude.com/spending/rate-limits`. That page carries a badge, and for this offering it always reads **Custom tier**. Every organization on Claude Models on Google Cloud (Anthropic managed) sees that label regardless of which usage tier it is really on.